**I've been advising for years and I'm picky about my files. When Claude's Wealthbox plugin documents a recommendation, what goes into the record?**

That job belongs to `document-recommendation-suitability`, one of the five skills in the Wealthbox plugin for Claude. The skill draws on two inputs, interaction evidence and current financial data, and combines them into a complete record. The record covers five things: the client context, the recommendation itself, the targeted risk, the supporting rationale, and the resulting work. So it holds more than the advice that was given. It also captures the client's situation, the risk the advice targets, the reasons behind it and the work that follows from it.